Turning control values into a readable instruction involves leaving out defaults and describing some numbers in words. A check such as `state.borderRadius !== DEFAULTS.borderRadius` decides whether a value enters the `parts` array at all. Shadow blur becomes a phrase:

```javascript
if (state.shadowBlur > 16) parts.push('a pronounced shadow');
else if (state.shadowBlur > 0) parts.push('a subtle shadow');

prompt.textContent = `Update the card to use ${parts.join(', ')}.`;
```

The last line joins the collected pieces into one sentence. This code sits inside `updatePrompt()`, the example prompt output pattern in Anthropic's `playground` skill from the claude-plugins-official repository.